For AI-powered meeting summaries in the Zoom Meeting SDK for Windows, the current getter is `GetMeetingAICompanionSmartSummaryHelper()`, which returns an `IMeetingAICompanionSmartSummaryHelper`. For AI Q&A about meeting content, the current getter is `GetMeetingAICompanionQueryHelper()`, which returns an `IMeetingAICompanionQueryHelper`. A legacy smart summary API also exists: `GetMeetingSmartSummaryHelper()` returns `IMeetingSmartSummaryHelper`, which the Zoom plugin's AI Companion example in Anthropic's knowledge-work-plugins repository marks as deprecated. All three getters are called on the same object, the `IMeetingAICompanionController`.

```
GetMeetingSmartSummaryHelper()              // DEPRECATED
GetMeetingAICompanionSmartSummaryHelper()   // Smart Summary
GetMeetingAICompanionQueryHelper()          // AI Query/Q&A
```